**Q: With agents writing code all night, wouldn't review become the choke point? Did League do anything about that?**

League saw the same risk and addressed it. According to Anthropic's case study, a principal engineer at League built a Claude-based bot to keep review from becoming the bottleneck. The bot triages every pull request by two criteria: the scale of the change and the risk. It was built for a workflow in which Swarm, League's internal orchestration tool, has teams of agents execute larger builds in parallel overnight, with an engineer reviewing that work the next morning.